An architecture diagram for a furniture-assembly help chat shows prompts going to an Azure-hosted Claude Sonnet 5.5 deployment on Microsoft Foundry. The developer upgrading to Claude Opus 5.6 assumes the drawing stays accurate.

It won't. On Microsoft Foundry, Claude Opus 5.6 is hosted only on Anthropic, so leaving an Azure-hosted deployment changes where the prompts are processed. The same holds when the Azure-hosted starting point is Claude Opus 5.5, Claude Opus 5, Claude Opus 4.8, Claude Sonnet 5 or Claude Sonnet 5.6.

The upgrade itself takes two steps. First, create a Claude Opus 5.6 deployment in Foundry, where the model's ID is `claude-opus-5-6`. Second, send that deployment's name as the model ID in requests. If the team names the deployment `assembly-chat-opus`, that name is what the code sends. The diagram's hosting box then needs redrawing.